**Q: Is there a kind of workload where "stronger Claude model at low effort" usually isn't the cheapest answer?**

Yes: input-heavy, single-shot, effort-flat work, meaning mostly input tokens, one turn per task, and little change in results when effort changes. In an eval-driven search over Claude model tier × effort this is the exception class, because per-token price dominates the bill. The procedure still starts in the usual place, the highest cost-plausible new-generation tier at low effort, and follows the staircase walk: down a tier on a pass, up in effort on a fail. What differs is the expected path. The walk should descend through the tiers quickly, so reserve your repeat runs for the bottom rows of the grid.